Letting a client check, proactively and deterministically, whether work is still progressing was the original aim of the Model Context Protocol (MCP) tasks proposal, SEP-1686, created 2025-10-20 and now kept as a historical record. A mechanism in which the client waits for a change notification to arrive cannot meet that aim, although it suits some use cases. The resource subscription model is push-based in exactly this way, which SEP-1686 counted as a drawback of tracking long-running operations with resources.